`review_level` on the Compliance API activity `claude_code_review_repository_updated` gives the level now set for a repository's Claude Code Review reviews, and `previous_review_level` gives the level before the change. Both use "low" (Quick), "medium" (Standard) or "high" (Deep). An absent `review_level` means the repository has no level set. It then uses the organization-wide level, which is `review_level` on the `claude_code_review_config_updated` activity, or Standard if the organization has none set either.